**Q: After running `validate_notebook.py` in claude-cookbooks I got a markdown file in `tmp/`. My understanding is that it's a review copy without cell outputs and I don't need to worry about committing it. Correct?**

Yes, on both points. The `validate_notebook.py` script, which the cookbook-audit skill in anthropics/claude-cookbooks uses for its automated checks, writes a markdown version of the notebook into the `tmp/` folder. That copy includes the code cells and leaves out their outputs, which makes the review cleaner. Its purpose is easier review: reading the markdown saves context compared with reading the raw .ipynb file, and the skill's manual review step works from it.

The `tmp/` folder is gitignored so that review artifacts like this one are not committed to the repository.